Volunteers at a youth soccer league text an agent to reschedule matches. The agent runs on the Claude API, and they complain that it is chatty: it announces its plan, looks up each field in a separate call, and then writes a paragraph to confirm one time change. The developer pays for all of those tokens.

Lowering the effort parameter addresses each symptom. Effort is the Claude API setting that trades thoroughness against token efficiency, written as `output_config: {effort: ...}`. At lower effort, Claude issues fewer and more consolidated tool calls, writes less preamble and gives terser confirmations. Coming down from a higher setting, the developer tries the level that is often a favorable balance:

```
output_config: {effort: "medium"}
```

The savings come out of thoroughness, so `max` remains the setting for work where correctness matters more than cost. Effort also requires a Claude model that supports it.